Exiting a stream loop on every idle event can abandon a Claude Managed Agents session that still expects input from the client. Going idle sometimes means the session is waiting for the client to act. A Java handler therefore reads the idle event's stop reason before leaving, and stays connected when it is `requires_action`, which the Anthropic Java SDK exposes as `isRequiresAction()`. Direct iteration as shown needs SDK 3.3.0 or later.

```java
try (var stream = client.beta().sessions().events().streamStreaming(session.id())) {
    for (var event : stream) {
        if (event.isSessionStatusIdle()) {
            if (!event.asSessionStatusIdle().stopReason().isRequiresAction()) break;
        }
    }
}
```